`ToolError` refuses a call from inside an overridden `execute` on a driver for the beta browser toolset, the driver being the class that operates the browser for Claude. With the Anthropic Python SDK you raise `ToolError`; with the TypeScript SDK you throw it. The `execute` override is where before and after hooks live, so a hook can reject a call this way.